A platform engineer at a logistics company wants her team's cloud coding sessions to run on machines inside the company's own network, next to its internal build servers. Claude Code self-hosted environments fit: they run Claude Code cloud sessions on runners that the organization deploys inside its network. They are in public beta on Team and Enterprise plans.

Her test runner already works, and she is tempted to point it at production that afternoon. She should harden the deployment first. A self-hosted runner executes arbitrary, model-directed code on her infrastructure on behalf of everyone who can dispatch a session to its environment, which includes any member of her Anthropic organization. The hardening work covers per-session containers, narrowly scoped credentials, default-deny network egress, least-privilege host identity and filesystem isolation, all before the environment is connected to production systems.